**Plugin marketplaces in a group's policy**

**Plugin marketplaces** is the field on the Enterprise Admin Console's **Plugins** page whose marketplaces `/plugin` in Claude Code lists as `offered by your organization`. It differs from most console fields when a group's policy also sets it. For most fields, the value in the policy replaces the organization-wide value. For **Plugin marketplaces**, a policy can instead add marketplaces to the organization-wide list for its group.